**Minimal correct handler for Managed Agents webhooks?**

Once the signature is verified, a Claude Managed Agents handler does three things: it switches on `data.type`, fetches the resource by its named ID, and returns a 2xx. The fetch is needed because the payload carries only the event type and IDs. In Python with Flask and the SDK's beta methods:

```python
import anthropic
from flask import Flask, request

client = anthropic.Anthropic()  # reads ANTHROPIC_WEBHOOK_SIGNING_KEY
app = Flask(__name__)

@app.route("/webhook", methods=["POST"])
def webhook():
    try:
        event = client.beta.webhooks.unwrap(
            request.get_data(as_text=True),
            headers=dict(request.headers),
        )
    except Exception:
        return "invalid signature", 400

    match event.data.type:
        case "session.status_idled":
            session = client.beta.sessions.retrieve(event.data.session_id)
            notify_user(session)  # your own function

    return "", 204
```

For production, add a check after `unwrap()` that skips any `event.id` already seen, since retries repeat that ID.